# Runbook: audit deployment variables before rolling out the new Anthropic SDKs

Run these steps for services that move to the Anthropic C# SDK v13, Go SDK v2 or Java SDK v3 (Claude API version `2026-10-21`) and pass no credential in code. In Java, that means clients built with `fromEnv()`.

1. **Work out which source wins.** Go down this list and stop at the first match: `ANTHROPIC_API_KEY`, `ANTHROPIC_AUTH_TOKEN`, `ANTHROPIC_PROFILE`, the workload identity federation variables, the active profile on disk. That match is the service's only credential. For Go services the order is unchanged from v1.

2. **Find hosts that define both the key and the token.** All three SDKs pick the API key there and warn a single time. Look for the warning on stderr for C#, in the log for Go and on `System.err` for Java.

3. **Find blank values.** C# v13 skips an empty `ANTHROPIC_API_KEY` or `ANTHROPIC_AUTH_TOKEN` as if it were unset, and Java v3 does too. For Java, inspect the `anthropic.apiKey` and `anthropic.authToken` system properties as well, since they count as the environment and follow the same rule. Java v2 took the empty value as the key or token.

4. **Verify profile names with a real request.** A C# v13 client looks for its credential when it is first used. If `ANTHROPIC_PROFILE` names a profile that doesn't exist, the `AnthropicClient` constructor no longer throws for it, and the first request does.

5. **Review two more variables on Go hosts.** `ANTHROPIC_CUSTOM_HEADERS` and `ANTHROPIC_WEBHOOK_SIGNING_KEY` now apply to every client that `anthropic.NewClient` builds. Go v1 read them only when no credential existed in the environment or in a profile on disk, so values that used to be skipped can now take effect.